The `anthropic-workspace-id` header takes a workspace ID as its value. Applications using the Anthropic Java SDK must set it on Claude API requests under one condition: the API key is a personal key or a service account key, and it is scoped to the organization. The Java SDK provides a per-request option for selecting the workspace.